**Commercial Terms and the Claude Science desktop app**

Anthropic's Commercial Terms, published at anthropic.com/legal/commercial-terms, were the license agreement that applied to Team and Enterprise users of the Claude Science desktop app. They did not cover every plan: Pro and Max users were subject to the Consumer Terms of Service instead. The desktop app has since closed, and Claude Science is now in Claude.